**Q: Which Claude models work with `strict: true` on tools? We run a mix of new and older ones.**

Strict tool use, which makes tool inputs follow the tool's JSON Schema, is supported on twenty models across five families:

- **Fable:** `claude-fable-5-2`, `claude-fable-5-1`, `claude-fable-5`
- **Mythos:** `claude-mythos-5-2`, `claude-mythos-5-1`, `claude-mythos-5`, `claude-mythos-preview`
- **Opus:** `claude-opus-5-6`, `claude-opus-5-5`, `claude-opus-5`, `claude-opus-4-8`, `claude-opus-4-7`, `claude-opus-4-6`, `claude-opus-4-5-20251101`
- **Sonnet:** `claude-sonnet-5-6`, `claude-sonnet-5-5`, `claude-sonnet-5`, `claude-sonnet-4-6`
- **Haiku:** `claude-haiku-5-5`, `claude-haiku-4-5-20251001`

Two of the IDs carry a date suffix, `claude-opus-4-5-20251101` and `claude-haiku-4-5-20251001`, so include it when comparing them with your configuration. Support reaches back to the 4.5 versions of Opus and Haiku, while the earliest supported Sonnet is `claude-sonnet-4-6`.